Compaction (in beta) can run on demand or at a token threshold, and the mode decides where Claude Opus 5.6 needs its larger `max_tokens` limit of at least 16,000, or 64,000 with streaming at `xhigh` or `max` effort. On demand, set the limit on the request that asks for the summary and handle a missing summary. At a token threshold, set it on every request that turns compaction on. A lower limit there can leave the summary cut off or missing, with no error.